The `dpa-review` skill (privacy-legal plugin, Anthropic's claude-for-legal repository) includes a privacy policy consistency check, because a signed Data Processing Agreement (DPA) can't promise something the privacy policy doesn't cover, and vice versa. It asks three questions. Does the policy list the purposes the DPA commits to? If the policy says "we never sell data", does any DPA clause look like a sale under CCPA? If the policy names subprocessor categories, does the DPA's subprocessor list match? Claude is told to flag mismatches, which the skill says usually mean the policy is stale rather than the DPA wrong.